**Two agents, one reading habit**

After moving from Claude Opus 5.5 to Claude Opus 5.6, a bicycle manufacturer notices that its parts-manual lookup agent opens far more material per question. The company also runs a coding agent and wonders whether one fix should cover both.

On some tasks with search or document tools, Claude Opus 5.6 can read more than Claude Opus 5.5, sometimes more than needed. For non-coding work showing this behavior, this instruction goes at the start of the system prompt:

```text
Keep each tool output small. Use narrow search terms and print only the few lines or the one section you need. Widen only if the first look misses. The reader sees only your final answer, not your research, so anything you found and left out is lost to them.
```

It suits the manual agent, after a quality check on real questions. It isn't recommended for the coding agent.